To find the code of an official Model Context Protocol (MCP) SDK, write the language name in lowercase, add `-sdk`, and look for that repository under github.com/modelcontextprotocol. C# is spelled out as `csharp`. The rule gives the ten GitHub repositories below, one per official library for building MCP servers and clients.

```
modelcontextprotocol/kotlin-sdk
modelcontextprotocol/php-sdk
modelcontextprotocol/java-sdk
modelcontextprotocol/swift-sdk
modelcontextprotocol/ruby-sdk
modelcontextprotocol/rust-sdk
modelcontextprotocol/go-sdk
modelcontextprotocol/csharp-sdk
modelcontextprotocol/python-sdk
modelcontextprotocol/typescript-sdk
```